**Worked example: fast mode for a live alert in Claude Tag**

An on-call engineer is working a live alert with Claude Tag in a Slack thread that runs on a Sonnet model. Her organization is on an Enterprise plan (Claude Tag is available on Team and Enterprise), and an Owner has allowed fast mode for the organization, which is required before anyone can use it.

Response time matters more than cost here, so fast mode fits. It is the same fast mode as in Claude Code: faster output at a higher cost per token. She sends this in the thread:

```text
@Claude !fast
```

Claude confirms with a reply. Because fast mode runs on Opus models and the thread was on Sonnet, Claude also moves the thread to the newest Opus model she can use and names that model in the reply. A thread already on an Opus model would have stayed on it. Either way, replies speed up only if that Opus version supports fast mode.

A teammate starts a second thread in the channel. It runs at standard speed, since fast mode covers only the thread where it was turned on.

Once the alert is resolved, she sends:

```text
@Claude !fast off
```

The thread returns to standard speed. Asking Claude to switch models would have had that effect too, as would a replacement of the thread's session, for example by a restart. The thread is still on Opus after `!fast off`, so she asks Claude to switch back to Sonnet.